**Q: Is it true that /draft-response, the skill in Anthropic's customer-support plugin, is supposed to write differently for an executive than for an engineer?**

Yes, that is one of its quality checks. Before the draft is presented, the skill tells Claude to verify that it suits the stakeholder level, meaning the kind of person who will read it. The checklist wording is "not too technical for executives, not too vague for engineers". A companion check deals with length, which has to be appropriate for the channel: shorter for chat and fuller for email. A chat reply to an executive and an email to an engineer should therefore differ in both technical detail and length.